**Personal connectors in Claude Tag: who can use them**

Personal connectors are the tools a member adds to their own claude.ai account, such as a calendar or email. In Claude Tag, which is Claude working in Slack, these connectors serve only the member who added them. Other people in a channel can't use them, even when the channel is shared and they talk to Claude there too. Claude uses a member's personal connectors only while working on a request that the member made themselves, and it asks for that member's approval before it starts using them in a channel.